**Q: Got a concrete example of a Claude Managed Agents tool where the key stays on my machine? Abstract descriptions aren't clicking for me.**

Take Linear's GraphQL API, in TypeScript. The agent's `tools` list declares a custom tool and contains no credentials:

```ts
tools: [{ type: 'custom', name: 'linear_graphql', input_schema: { /* query, vars */ } }]
```

Your orchestrator, the process reading the session's SSE stream, handles allowed calls to that name using the host's key:

```ts
if (event.type === 'agent.custom_tool_use' && event.name === 'linear_graphql' && event.evaluated_permission === 'allow') {
  const result = await linear.request(event.input.query, event.input.vars)
}
```

It then returns `result` in a `user.custom_tool_result` event. Swap the Linear request for the `gh` CLI, a local eval script, or anything else that needs host-side auth or binaries, and the shape is unchanged.